**Q: Single agent to multi-agent in finance: when and how?**

In Anthropic's financial services guide to building autonomous AI agents, the move happens in Phase 2 of the roadmap, the stage for expanding strategically after a pilot has proved value. The guide calls this coordinating agents and advises progressing from single agents to teams of agents. Its example is letting research agents feed portfolio construction agents, so that one agent's output supplies another's work. It also sets an order: start with simple workflows before attempting complex orchestration. Agent networks that run complex workflows appear later, in Phase 3, when the institution scales across the enterprise.